The label **Customer use**, in Anthropic's Verification Portal, describes a cloud account behind a product or service that people outside your business use. You can meet it while linking an AWS account or a Google Cloud project, when the portal asks about the account's purpose. Two details don't change the classification: the product can be free, and its end users can have no way to prompt the model. The other available answer is **Internal use**.